A cloud administrator at a publishing house runs the Claude apps gateway and sends just one model to Amazon Bedrock, while the others go to a different upstream. He assumes that Claude Desktop on third-party (3P) will notice which requests reach Bedrock and adjust how editors' online lookups are handled.

It can't, because Claude Desktop doesn't see which upstream the gateway routes to, and Amazon Bedrock has no native Web Search. When the Claude apps gateway uses Bedrock for any model, the administrator should configure the built-in web search by adding the bundled `websearch` server to `managedMcpServers`. That server runs search in the desktop app and works on every provider.

If he prefers to turn web search off, he adds `"WebSearch"` to `disabledBuiltinTools` in the gateway's Claude Desktop overlay. That entry also blocks the built-in search tool, so he picks one approach and not both.